How urgent is the sandbox migration? A developer at an insurance-quoting startup has confirmed that the document-parsing agents on Google Kubernetes Engine (GKE) still use the older sandbox API, and the sprint is already full.

The GKE version sets the urgency for self-hosted Claude Managed Agents sandboxes that remain on the Agent Sandbox add-on's `v1alpha1` API:

| GKE version | APIs served | Action |
| --- | --- | --- |
| Before 1.36.3-gke.1767000 | `v1alpha1` | Hold upgrades, then move to `v1beta1`. |
| 1.36.3-gke.1767000 or later, but before 1.37.2-gke.1325000 | Both | Hold upgrades and move immediately. |

In the second range, unmoved sandboxes can break even though GKE serves both APIs, so the work belongs at the top of the sprint. Holding upgrades means configuring a GKE maintenance exclusion and finishing the move before it ends. Neither row applies at 1.37.2-gke.1325000 or later, where `v1alpha1` is removed and the cluster needs recovery.